**Q: Once an earnings date is on the calendar from the catalyst-calendar skill, can I treat it as fixed?**

No. The catalyst-calendar skill in anthropics/financial-services warns that earnings dates shift. It says to verify them closer to the date against company IR (investor relations) pages and Bloomberg/FactSet. A related note concerns pre-announce risk: the skill says to track companies with a history of pre-announcing. That applies in both directions, whether the past pre-announcements were positive or negative. In practice, the instruction is to recheck each listed earnings date as it approaches and to keep watch on the covered companies that have pre-announced before.